**Checking whether a Desktop scheduled task ran**

If you wonder whether last Tuesday's local code review happened or was passed over, Claude Code Desktop keeps the answer on the task's detail page. All of the task's earlier runs appear there, including those that Desktop skipped. When the run you want is further back than the entries on screen, click **Show more** to bring in older ones. This record is the task's **History** list.